**How to cancel a Message Batch with curl on the Claude API**

These steps stop a Message Batch (a group of requests submitted through the Message Batches API) with the beta cancel endpoint.

1. Put the batch's ID in the shell variable `MESSAGE_BATCH_ID` and your key in `ANTHROPIC_API_KEY`. The ID fills `message_batch_id`, the string path parameter in `/v1/messages/batches/{message_batch_id}/cancel`.

2. Send a POST with an empty body:

```bash
curl https://api.anthropic.com/v1/messages/batches/$MESSAGE_BATCH_ID/cancel \
    -X POST \
    -H 'Content-Length: 0' \
    -H 'anthropic-version: 2026-10-21' \
    -H "Authorization: Bearer $ANTHROPIC_API_KEY"
```

3. Read the reply, which is a `BetaMessageBatch` object. An example 200 response looks like this:

```json
{
  "id": "msgbatch_013Zva2CMHLNnXjNJJKqJ2EF",
  "archived_at": "2024-08-20T18:37:24.100435Z",
  "cancel_initiated_at": "2024-08-20T18:37:24.100435Z",
  "created_at": "2024-08-20T18:37:24.100435Z",
  "ended_at": "2024-08-20T18:37:24.100435Z",
  "expires_at": "2024-08-20T18:37:24.100435Z",
  "processing_status": "in_progress",
  "request_counts": {
    "canceled": 10,
    "errored": 30,
    "expired": 10,
    "processing": 100,
    "succeeded": 50
  },
  "results_url": "https://api.anthropic.com/v1/messages/batches/msgbatch_013Zva2CMHLNnXjNJJKqJ2EF/results",
  "type": "message_batch"
}
```

4. Check the fields you need. The `id` identifies the batch, and `type` is `"message_batch"`. Five timestamps appear: `archived_at`, `cancel_initiated_at`, `created_at`, `ended_at` and `expires_at`. The `processing_status` field sits next to them.

5. Look at `request_counts`, which breaks the batch down into five tallies: `canceled`, `errored`, `expired`, `processing` and `succeeded`. In the example, 10 requests are canceled while 100 are counted as processing.

6. Keep `results_url` for later. It follows the pattern `https://api.anthropic.com/v1/messages/batches/{message_batch_id}/results`, so it is the same batch path as the cancel call with `/results` in place of `/cancel`.